**Updating hooks and rules that name a short `%TEMP%` path**

If a hook or permission rule on Windows refers to the temp folder by its short (8.3) path, add the long form of that path alongside it. The reason goes back to December 7, 2026, when Claude Code 2.1.339 switched its temp paths to long names on systems whose `%TEMP%` has a short name.